Probing with `server/discover` is a step that SEP-2575, the stateless Model Context Protocol (MCP) proposal created on 2025-06-18 (status Final), recommends for STDIO clients that also support a legacy version requiring `initialize`. A client that supports only new-style stateless versions, meaning versions from after the SEP, has no need to probe. It uses its preferred version and handles any `Unsupported protocol version` errors normally.